Different Model Context Protocol (MCP) servers are building similar features for organizing their primitives (Tools, Resources, Prompts, Tasks), yet without standardization clients are limited in how effectively they can use those features. Settling on one canonical pattern may be premature while many mechanisms are still emerging. The response is a set of reference extensions covering several strategies, among them grouping, tool-search and code-mode, supported by the MCP Progressive Disclosure Working Group.